**Q: I assumed that using Claude on a Word file means copying the text into a chat window and then pasting the reply back. Is that how Claude for Word works too?**

No. Claude for Word works with you directly in your document. The document you have open in Word is the place where you and Claude do the work together, so the copy-and-paste round trip you describe, from Word to a separate chat and back again, is not the idea behind this product. If what you want is Claude's help on a Word document in the document itself, Claude for Word is the Anthropic product that fits that need.